**Worked example: testing a slash command that takes a file path**

Suppose an author has written a Claude Code slash command in `.claude/commands/my-command.md` that takes an argument through `$1` and loads a file with the `@` reference syntax. She follows the testing guide of the plugin-dev plugin's command-development skill (GitHub repository anthropics/claude-plugins-official), where `/cmd` stands for the command.

She starts with empty arguments, `/cmd ""` and `/cmd '' ''`. Next come arguments containing spaces, dashes, underscores, slashes and nested quotes, such as `/cmd 'arg with "quotes"'`. A 10,000-character argument and four unusual paths follow:

```bash
> /cmd $(python -c "print('a' * 10000)")
> /cmd ./file
> /cmd ../file
> /cmd ~/file
> /cmd "/path with spaces/file"
```

Imagine that the argument is not substituted. The guide's remedy is to verify the placeholders in the command file and to test a minimal command first:

```bash
grep '\$1' .claude/commands/my-command.md
grep '\$ARGUMENTS' .claude/commands/my-command.md
echo "Test: \$1 and \$2" > .claude/commands/test-args.md
```

If substitution works but the file reference does not, she checks the `@` syntax, the file's existence and its permissions:

```bash
grep '@' .claude/commands/my-command.md
ls -la /path/to/referenced/file
chmod 644 /path/to/referenced/file
```

These runs address the Edge Cases category of the skill's pre-release checklist, which covers missing and invalid arguments, non-existent files, special characters and long inputs. Three categories come after it. Integration covers other commands, hooks and MCP (if applicable) and state management. Quality covers performance, security, error messages, output formatting and documentation. Distribution requires testing by others, incorporated feedback, an updated README and examples.